**Q: I'm new to clinical teaching. What problem does Anthropic think Claude for Law School Clinics is addressing? Why can't clinics just take more clients?**

The plugin's README describes clinics as "structurally capacity-constrained." One supervising professor manages 5–10 students. Each of those students carries only a handful of cases while also taking classes, and the students turn over every semester. On top of that, the README says, administrative tasks consume hours that could go to advising clients. It names intake write-ups, first drafts, research starting points and status updates. The consequences it lists are long waitlists, limited caseloads and people who give up waiting. Those administrative hours are what Claude for Law School Clinics is designed to reduce.